**Questions and answers: choosing channels for a Claude company newsletter**

*Why hand this job to Claude?*
The payoff is time. Claude can read across a company's channels, work out what matters to you, and present it as a digest in the style of a publication. Hours of catching up across channels and platforms become minutes of curated reading. Claude needs access to your workspaces first, through the Slack connector and the Google Drive and Gmail integrations in Settings > Connectors.

*Can I tell Claude exactly which Slack channels to read?*
Yes. The prompt can list channels by name. Claude Academy's example uses #company-announcements, #product-updates and #leadership.

*What if a big decision was made in a channel I forgot to list?*
Cover that case in the wording. After the named channels, ask Claude to pull from any others where major decisions happened:

```
Pull information from relevant channels in my Slack, such as
#company-announcements, #product-updates, #leadership, and any
other channels where major decisions happened.
```

*I don't yet know which channels make the best digest. Is that a problem?*
No. Preferences can be tuned over time. You will discover which channels work best for sourcing information and how you like the content formatted, and you can pass that along to Claude as feedback.

*What can I do once I know my preferences?*
Ask Claude to create a Skill. A custom Skill is something Claude can help you build, and the time to request one is when you have learned your preferred formatting and channels and given Claude that feedback.